**Q: Our lab is on a Team plan, and I have my own key for one of the databases that a Claude Science plugin queries. Can I just plug it in, or does our admin need to do something?**

An Owner has to act first. Claude Science lets you save your own API key for a site that a plugin uses, but on Team and Enterprise plans an Owner starts by turning on the **API keys for plugins** toggle in **Organization settings > Capabilities**.

The site may also be waiting for approval, which happens when a plugin update adds a new site. In that case the Owner allows the site on the same **Organization settings > Capabilities** page. Once that's done, you can save your own key for the site.